**Q: Once we've told Claude our timezones in Claude for Manufacturing onboarding, does anything verify that what we said is true?**

Yes. Part 3 of the time interview is the offset self-check, which `time-config.md` calls the point of the whole interview. A declared configuration is only a claim, so Claude tests it against the data in four steps:

1. Find one event recorded in two systems.
2. Convert both timestamps into a single zone, using the zones declared in Part 1.
3. Compare them. They should agree to within the systems' own recording granularity.
4. Report the observed skew, meaning the gap between the two times, whether or not it is zero.

A zero result still gets reported, because it confirms the configuration.